Two sister cinemas compare setup screenshots. One reaches Claude through Claude Platform on AWS and chose its Amazon S3 bucket in two places. The other uses Claude Platform and chose it in only one. Each suspects the other made a mistake.

Both can be right. When setting up customer-owned storage for Enterprise Frontier Safeguards (EFS, in beta) on a workspace's **Data retention** page in the Claude Console, everyone selects the bucket under **Sealed Safety Data storage**. The second field, **Safety Case and Transcript storage**, depends on the platform:

- **Claude Platform on AWS:** select your bucket there as well.
- **Claude Platform:** the field is optional. You can select your bucket if it can receive Transcripts and Safety Cases.

Leaving it empty on Claude Platform has a consequence. The second cinema's team gets Safety Cases only if its organization has access to the Safety Cases API.